When something in an RPG Maker game fails to happen, Claude can look for the reason by following one element across the entire game. The element can be any of four kinds: a switch, a variable, an item or a quest. In oasis-b's RPG Maker Helper plugin, which covers MV and MZ projects, this task belongs to the `/trace` command.